**Narrowing an agent's tools when its input cannot be trusted**

An agent built on Claude Managed Agents (beta) often reads text that its operators did not write. For such an agent, the question to review is which tools and which credentials it holds at the moment it reads that untrusted input.

The rule is specific. A tool that writes files, runs commands, or changes records must not have its `permission_policy` set to `always_allow` on an agent that reads untrusted input. The permission policy is a per-tool setting that governs approval of risky actions.

A second setting works earlier, by deciding which tools are present at all. With `default_config.enabled` set to `false` on the agent toolset, you enable the needed tools one at a time. The two settings complement each other: the toolset default keeps the set of tools small, and the policy controls approval for those that remain.

The web tools add a further limit. `web_search` and `web_fetch` each have their own `allowed_domains` allowlist, and the lists answer different questions. The search list names the sites you want results from. The fetch list names only the sites the agent needs.

Consider an agent that summarizes comments submitted through a public form and consults a product's help site. Its operator disables the toolset default, enables `web_search` and `web_fetch`, and gives each an allowlist. If a tool that updates customer records is added later, the comments are still untrusted input, so that tool cannot be on `always_allow`, and the credentials the agent holds need another look.